# Headers rejected as malformed in Claude Desktop configuration

A comma-separated string like `"Name=value,…"` or a list like `["Name: value", …]` no longer works for header settings in Claude Desktop once the cut-off of October 7, 2026, 12:00 PM Pacific Time has passed. The app treats such a value as malformed and sends none of the headers or resource attributes. Version v1.40609.0 (2026-08-27) announced this deprecation and pointed to the JSON object form, for example `{"Name": "value"}`. Four keys fall under the rule: `bootstrapHeaders`, `inferenceCustomHeaders`, `otlpHeaders` and `otlpResourceAttributes`.